**Browser verification errors when signing in to Claude Code**

Two messages in Claude Code's browser sign-in can trace back to a proxy blocking a verification host. "Incompatible browser extension or network configuration" appears when claude.ai's Cloudflare browser check can't finish because `challenges.cloudflare.com` is blocked. A "couldn't verify your browser" message can come from the hCaptcha check, which needs `hcaptcha.com` and `*.hcaptcha.com` for claude.ai and Anthropic Console accounts alike. Users with claude.ai accounts need one more host for hCaptcha, `captcha.claudeusercontent.com`.